Resumable Messages, the Claude Messages API beta (header `resumption-2026-10-08`) for resuming a paused turn, has specific rules for use with four other features: the SDK, tools, message threads and the Message Batches API. Tools offer one example. At a `tool_use` stop, the response's `content` is added to the turn's `assistant` message, and the client tool rules apply because earlier responses in the turn can also hold tool calls. Anthropic's page on Resumable Messages with other features collects the rules for all four.